**Planning a research agent: are web fetch and async tools compatible?**

*We're scoping a research agent on Claude Managed Agents. It calls our internal catalog through a custom tool, gets back article links, and reads them with web fetch. Anything that could bite us if async tools are enabled?*

The combination is supported in the Claude Managed Agents beta (header `managed-agents-2026-04-01`), but your design touches its one caveat. With async tools, a URL inside a custom tool's result might not count as a URL that appeared in the session. Your catalog links arrive exactly that way, so don't build on the assumption that they qualify. For any article that the agent must fetch, confirm that the URL is one you expect, then send it in a `user.message` event.